**Q: My export step has to end with `output.csv` on the local drive, pulled from Claude's Files API. Could someone show a complete C# example, disposal included?**

Download the file, open the response body as a stream, create the target file, and copy one into the other. Here it is with Anthropic's C# SDK:

```csharp
using System.IO;
using Anthropic;

AnthropicClient client = new();

using var download = await client.Files.Download("file_011CNha8iCJcU1wXNR6q4V8w");
await using Stream body = await download.ReadAsStream();
await using FileStream target = File.Create("output.csv");
await body.CopyToAsync(target);
```

`Download` returns an `HttpResponse`, held here by `using var`. The body stream and the `FileStream` each get `await using`. Replace the sample ID with your own file's ID. No beta header is involved, because the Files API is out of beta, but that requires SDK 12.41.0 or later.